Program verifications, a part of Settings > Account in Claude, is where a verified researcher applies Claude Team plan for scientists pricing to an existing Team plan. It works for a Team plan that you manage, and only once your eligibility for the discounted plan has been verified through the application flow at claude.ai/labs-verification/attestation. The discounted plan is meant for academic and non-profit research groups and labs.